**Keeping a Console balance from running out**

Two Console settings help a prepaid balance last for Claude Code. Auto-reload, available at platform.claude.com/settings/billing, tops the balance up before it reaches zero. Per-workspace spend caps stop one project from consuming the whole organization's credits. If the balance has already run out, buy more credits on that billing page. These steps address the Claude Code error `Credit balance is too low`.